# Glossary: Claude Managed Agents Terms Introduced on June 30, 2026

**`agent_with_overrides`.** A value for `type` inside the `agent` parameter when creating a session. It let a caller replace the model, system prompt, tools, MCP servers, or skills for that one session. The agent itself stayed unchanged.

**Event deltas.** An opt-in addition to a session's event stream, requested with the `event_deltas[]` query parameter on `GET /v1/sessions/{session_id}/events/stream`.

**`event_start` and `event_delta`.** The two events that carried the preview once event deltas were requested. They showed an agent message's text while it was being generated. The complete message arrived afterward as an `agent.message` event.

**`injection_location`.** A setting on environment variable credentials stored in a vault. It determined where the credential's value was substituted at egress, meaning as the agent's outbound request left. The choices were the request headers, the request body, or both.

**`prev_page`.** A cursor that `GET /v1/sessions` began returning next to `next_page`. It added backward pagination to the session list. The cursor went back to the API as the `page` parameter, which returned the previous page:

```
GET /v1/sessions?page=<value of prev_page>
```

**Lifecycle webhooks.** Webhook coverage was extended to three lifecycles: agents, deployments, and deployment runs. A receiver could react to a newly published agent version, a paused deployment, or a failed scheduled run without polling. The supported event types were grouped as Agent events, Deployment events, and Deployment run events.